# Enterprise Frontier Safeguards on Claude Platform: scope, setup stages and people

Enterprise Frontier Safeguards (EFS) is a beta offering that an organization configures in the Claude Console. Its availability rests on the organization's agreement with Anthropic, for example the Internal use only terms, the Commercial Terms of Service and the Service Specific Terms.

The unit of coverage is the workspace. Once EFS is on for a workspace, it applies to every request sent there and to every model called there. An organization that wants EFS on part of its traffic therefore splits that traffic into separate workspaces and turns EFS on only where it is wanted. One workspace is excluded outright: the Default Workspace can't use EFS.

Setup runs through five parts:

1. Get access.
2. Add cloud resources, meaning storage buckets and encryption keys.
3. Turn on EFS for a workspace.
4. Set a policy for new workspaces, which is optional.
5. Check the setup.

Planning belongs ahead of the first part, since several of the choices along the way can't be undone.

Three groups of people share the work. A cloud admin runs a setup file that comes from the Claude Console. The file creates the bucket and a key, and it grants Anthropic access, on either Amazon S3 or Google Cloud Storage. An Organization Admin works inside the Claude Console to connect that bucket, turn on EFS for each workspace and attach any key. Reviewers take over once setup is finished, and their job is to review Safety Cases.